**Which wins in Claude Desktop: MDM or the bootstrap server**

Once Claude Desktop has a response from an organization's bootstrap server (the HTTPS endpoint that returns per-user settings), that response becomes the configuration in effect, and MDM values are not read for any key the server is allowed to set. The MDM profile keeps the job of telling the app where the server is and how to reach it. It does so with `bootstrapUrl`, optionally `bootstrapOidc` or `bootstrapHeaders`/`bootstrapHeadersHelper`, and the opt-out key `bootstrapEnabled`. These keys together form the trust anchor.